**Saying "still running" in the text doesn't keep a tool call open**

The block below tells Claude in words that work continues, yet as a first result it ends the call:

```json
{
  "type": "tool_result",
  "tool_use_id": "toolu_01",
  "content": "Started job 12. The tests are still running."
}
```

No later result can be sent for `toolu_01`, because the Claude API decides finality from the block's fields and not from its wording. The missing piece is `"status": "running"`, which a custom tool call needs on its very first result in order to be async and receive its real output later.